**How do I justify risk detection to my manager?**

*She wants concrete use cases before we enable it on our self-hosted Claude Managed Agents server.*

Give her the three situations where this daily review of sessions by Claude is a good fit:

- **Agents have access to code, credentials, or internal systems.** Risk detection can show when an agent misuses that access, so nobody has to read every session history.
- **You want to know how to fix a risk.** Findings come with a recommended fix.
- **An agent keeps taking risky actions and should be stopped.** Risk detection can pause agents automatically once automatic pause is on.

Mention the trade-offs as well: checks are billed to your organization, and reviewed session content goes to your inference provider.